`CLAUDE_CODE_NEW_VIRTUAL_LIST` chooses which code scrolls the conversation in Claude Code's fullscreen rendering, a research preview that reduces flicker and keeps memory flat in long conversations. With this environment variable at `0`, scrolling uses the earlier code. At `1`, it uses the rewritten code. Claude Code v2.1.341 or later is required.

```bash
export CLAUDE_CODE_NEW_VIRTUAL_LIST="0"
claude
```